A rollback is the remedy for a self-hosted Claude Managed Agents upgrade that leaves you with a problem you can't fix; it takes the deployment back to the release that ran before. It isn't the first step when the upgrade itself failed. Troubleshoot that upgrade first, since it may still be possible to complete it. If the deployment uses workload authorization grants, read the rollback rules for grants before going further, because rolling back can lose their credentials or reinstate access that you removed.